# Choosing a PagerDuty key for Claude Tag

The PagerDuty connector for Claude Tag lets Claude read incidents and on-call schedules in channels where the connector is on. Claude signs in with its own credential rather than a person's, so the API key that you save in the connector determines what Claude can do in PagerDuty. There are three keys to consider.

**General-access, read-only.** This is the key to generate for the connector. It fits the connector's purpose, which is reading incidents and on-call schedules during incident work.

**Read-write.** With this key Claude can also acknowledge and resolve incidents. Pick it only if your team wants Claude to take those actions, and then turn the connector on only in a private incident channel.

**User Token.** A User Token key also works with the connector, but it inherits the permissions of the PagerDuty user it belongs to.

Your PagerDuty role decides which keys you can create:

| Your PagerDuty role | What is available |
| :- | :- |
| Admin or Account Owner | Can create a general-access key |
| Non-admin | Sees only User Token keys |

If you are not a PagerDuty admin, you have two routes. You can ask an Admin or Account Owner to generate the general-access read-only key, or you can use a User Token key and accept that Claude's access will follow that user's permissions. PagerDuty's guide to generating a general-access REST API key is at support.pagerduty.com.